Dictation in the Claude in Chrome side panel was added with Claude Desktop v1.37937.0 (2026-08-25), where it was listed in the Cowork notes. It came with one setup step: the user has to allow the microphone, one time, in the Claude in Chrome extension's settings. That permission is granted in the extension's own settings and needs granting only once.